Two skills, taken in a fixed order, make up the chain for building a custom mobile video session product in React Native with the Zoom plugin for Claude:

1. `video-sdk/react-native`
2. `zoom-oauth`

The React Native Video SDK skill therefore precedes the OAuth skill. This ordering appears under the heading "Skill Chain" in the React Native Video Sessions use case of the partner-built Zoom plugin, in the repository anthropics/knowledge-work-plugins.